A credential from AWS, Google Cloud, or a company's authorization server can outlive the Claude Tag connection that produced it. Claude obtained it by exchanging its identity token, and it keeps working with the issuing system until its own expiry. Claude itself stops using the connection within roughly a minute. This is the expected outcome of removing a cloud role or authorization server from Federated agent access.